`client_id` is an optional field in an entry of `agent_identity.wag.authorization_servers`, the file-only list of OAuth authorization servers for workload authorization grants on a self-hosted Claude Managed Agents server. It carries the OAuth client ID and has no default. Set it when the authorization server needs a registered client. No client secret accompanies it, because the agent identity signing key is what authenticates the client.